**SEO by Markifact: an overview**

SEO by Markifact is a plugin listed in the Claude marketplace. Its subject is search engine optimization (SEO), the work of improving how a website appears in search results, and its stated purpose is to let a person track rankings, traffic and indexing in Claude. Rankings are the positions a site's pages hold in search results, traffic is the visits the site receives, and indexing is the step by which a search engine adds a page to the set it can show to searchers.

The plugin works through Markifact's SEO MCP. MCP stands for Model Context Protocol, a way of connecting Claude to outside tools and data. According to the marketplace listing, this MCP pulls reports from two search engine services for site owners: Google Search Console and Bing Webmaster.

Markifact's listing also describes work that goes beyond reading reports. The SEO MCP inspects indexing, and it submits sitemaps and URLs. A sitemap is a file that lists a site's pages for search engines, and a URL is the address of a single page. On actions that alter something, the listing states a condition in one sentence: "Every change waits for your approval." By Markifact's account, then, the plugin does not make a change until the user has approved it.